You have turned off all your other Claude Code mods, yet your mod's `settings.read` hook still has no effect and `settings.read: refused to the engine` remains in the debug log. The keys can still be set another way, because the refusal discards only what hooks returned and leaves the settings' own values standing. Write the keys that the hook was meant to supply into a settings file, whose values take effect even while the refusal is being logged.